Sharing request code among all the endpoints of Anthropic's Compliance API depends on one habit: state an available API version on every call. Endpoints treat a missing version differently from one another, so sending it consistently keeps the same code working everywhere under `/v1/compliance/*`. The version travels in the required `anthropic-version` header. In cURL, with `2026-10-21` as the example version, the option reads:

```bash
-H "anthropic-version: 2026-10-21"
```